Anthropic's `k12-lesson-plan-creation` skill keeps a single-document revision local. Under Step 5d, which covers revisions, a change aimed at one document stays in that document and does not carry over to the rest of the lesson package. The skill gives two sample teacher requests of this kind: "more workspace on the worksheet" and "add a column to the observation grid".